"Can I have the history condensed every 20 messages, or at 30,000 tokens?" asks someone building a gardening advice chat whose users return all season. The relevant feature is threshold compaction in the Claude Messages API (beta, header `compact-2026-01-12`), in which the API summarizes older context automatically. Its timing comes from the `trigger` object of the `compact_20260112` edit.

Neither idea is possible as stated. Message counts can't be used because `input_tokens` is the only supported trigger type, and 30,000 is too low because `value` must be at least 50,000 tokens. With `trigger` omitted, the default is `{"type": "input_tokens", "value": 150000}`.

The earliest setting available to the gardening chat is the minimum, placed in `context_management.edits`:

```json
{
  "type": "compact_20260112",
  "trigger": {"type": "input_tokens", "value": 50000}
}
```